**A workspace gained a record after one channel request**

You send a request about a single Slack channel and then find its workspace in Claude Tag's lists. That is expected when your organization owned the workspace but Claude Tag held no settings record for it. The record would also have been created had Claude been used there for the first time. You can't reverse it with a workspace call, because no endpoint removes workspaces. In the beta Claude Tag API (Claude Enterprise only), the sole endpoint with this effect is Set Up Slack Channel.